# build-mcp-app and build-mcpb compared

Anthropic's `mcp-server-dev` plugin, in the GitHub repository `anthropics/claude-plugins-official`, holds three skills that combine into a complete path for building an MCP server. One of them, `build-mcp-server`, is the entry point. The other two, `build-mcp-app` and `build-mcpb`, are specialized, and they solve different problems.

| | `build-mcp-app` | `build-mcpb` |
|---|---|---|
| What it does | Adds interactive UI widgets | Packages a local stdio server with its runtime |
| What users get | Forms, pickers and confirm dialogs rendered inline in chat | A server they can install without Node or Python |
| Where it applies | Remote servers and MCPB bundles | Servers that must touch the local machine |

The first skill concerns the interface that appears in the conversation. The second concerns packaging and installation: an MCPB bundle carries the server's runtime along with the server itself, which is why the person installing it does not need Node or Python.

The two are not mutually exclusive in what they apply to. Because `build-mcp-app` works on MCPB bundles as well as on remote servers, in-chat widgets are available to either kind of deployment.

Both skills, like the entry skill, ship reference files for the parts that do not fit in their main instructions. Across the plugin, these files deal with widget templates, manifest schemas, security hardening, the writing of tool descriptions, and auth flows (DCR/CIMD).